A commercial property manager has a very long lease and needs to find one clause about repairs, see which part of the lease it sits in, and read its exact wording. The Definely plugin in the Claude marketplace, a set of contract review tools for legal teams, lists five tools for moving around a document and retrieving its text:

```
get_document_table_of_contents
get_containing_section
get_items_in_this_section
fetch_text_by_item_name
get_text_of_this_item
```

The names indicate the division of work. The first gets the table of contents, the second gets the section that contains something, and the third gets the items within a section. The last two return text, one by an item's name and the other for a particular item. Definely's listing describes what lies behind the tools as live, deterministic access to contract structure for AI assistants.